# Timing matters: what to do before the next `terraform apply`

Two operating rules of the Anthropic Terraform provider (`anthropics/anthropic`) concern work that has to happen before another apply runs. In both, Terraform state, the stored record of managed objects, has fallen out of step with Claude Platform.

## An outside change that only shows for a while

Drift is a change that someone makes to a managed resource without going through Terraform. Running `terraform plan` on a schedule detects it. A second command belongs on the same schedule:

```bash
terraform plan
terraform plan -refresh-only
```

The refresh-only plan reveals a federation rule that a person enabled in another workspace. It does so only while no `terraform apply` has run since that change. Once an apply happens, the command no longer shows it.

## An object that state never recorded

When an apply is interrupted, a resource may already exist on Claude Platform with no matching entry in state, the same gap that a failed create can leave. Applying again without dealing with it can make a duplicate or end in failure. The sequence is:

1. Check whether the object exists.
2. If it does, write an `import` block with its import ID, which the resource's Terraform Registry reference page shows.
3. Run `terraform plan -generate-config-out=generated.tf` to produce the resource block.
4. Add the values that generation omits: secrets in arguments ending in `_wo`, skill files in each skill's `file` blocks, and sensitive URLs that were left `null`.
5. Review with `terraform plan`, then complete the import with `terraform apply`.